**Apply again** and **Contact support** are the two responses to the **Not eligible yet** status on an Enterprise Frontier Safeguards (EFS, in beta) application page in Anthropic's Verification Portal. The status means either that Anthropic didn't approve the application or that the approval ended. If the page names a time when the company can reapply, the company waits until then and clicks **Apply again**. With no such time shown, **Contact support** is the right choice.